**Worked example: an MFA sign-in that outlasts Claude Code's AWS timeout**

A developer uses Claude Code with Amazon Bedrock and signs in through SSO with MFA, using the wrapper `aws-vault`. A request fails:

```text
API Error: Could not load AWS credentials · AWS default-chain credential resolve timed out. Check or refresh your AWS credentials and try again.
```

The message says that the AWS default credential provider chain went 60 seconds without producing credentials. Resolution happens locally, so Bedrock never saw the request, and the same holds for Claude Platform on AWS and the Mantle endpoint. Claude Code had already cleared its credential cache and retried before printing the error, which means the chain stalled more than once.

The developer tests the chain outside Claude Code, in the same shell and with the same `AWS_PROFILE`:

```bash
aws sts get-caller-identity
```

A hang here would call for fixing the profile. The common causes of this timeout are a `credential_process` command waiting for input it can't receive and, in a container or VM, an instance metadata service (IMDS) that never answers the chain's probe. In this case the command succeeds, but only after the developer finishes an MFA prompt that takes longer than a minute.

Two remedies are available. One is to complete the sign-in before starting Claude Code, for example with `aws sso login --profile myprofile`. The other suits a chain whose interactive sign-in legitimately needs more than 60 seconds. `CLAUDE_CODE_AWS_CHAIN_RESOLVE_TIMEOUT_MS` raises the limit and takes milliseconds, so this line allows two minutes:

```bash
export CLAUDE_CODE_AWS_CHAIN_RESOLVE_TIMEOUT_MS=120000
```